Changing a permission rule without waiting for Claude to finish became possible in Claude Code 2.1.234, released on August 17, 2026: the edit took effect for the remainder of the turn in progress, and the command for it is `/permissions`. Adding a directory during work also became possible, with this command:

```
/add-dir <path>
```

Six dialogs started opening mid-turn in the fullscreen terminal interface (TUI): `/advisor`, `/config`, `/help`, `/theme`, `/autocompact` and `/add-dir`.